**What can still go wrong after adding an MCP install consent dialog?**

*We've shipped the approval prompt in our MCP client's one-click local server flow. For our threat model, what gaps does the proposal itself admit?*

SEP-1024, the Final Model Context Protocol (MCP) proposal created 2025-07-22, names three residual risks that persist even with consent dialogs for local server installation:

- **User override:** a person approves a malicious command despite the warnings.
- **Sophisticated obfuscation:** an advanced attacker crafts a command that appears legitimate.
- **Implementation gaps:** an MCP client implements the controls incorrectly.

The third one applies directly to your team, so compare your dialog with the requirements: the untruncated command, all arguments, a warning, affirmative approval, and a cancel option. SEP-1024 doesn't reflect later protocol changes, and the current specification is authoritative.